**Q: I timed a single request at two Claude effort levels and multiplied by our usual eight loop steps. Good enough as an estimate for the agent?**

Probably not, because the eight is unlikely to hold still. Effort on the Claude API sets how many tokens the model spends, tool calls included, and in an agent loop a different level usually changes the number of calls as well as the size of each one. Your multiplication captures only the per-call part. An agent that took eight calls at one level may take a different number at another, and total task time follows from both quantities. Run whole tasks from your eval at each effort level, and record the calls per task next to the seconds so you can see which of the two moved.